**Pointing Claude to a resource from a custom tool**

Sometimes a tool result should reference an item by URI. In the Claude Agent SDK, for Python and TypeScript handlers, such a reference is converted before it reaches Claude: the link's name, URI, and description arrive as one text block per link. The handler gets this behavior by returning a `resource_link` block in `content`. It differs from a `resource` block, which embeds the actual content in its `text` or `blob` field.